After two rounds spent rephrasing one sentence of a prompt, a developer improving a Claude-powered app against a fixed eval has other options. Editing a tool description or adjusting an API parameter may reveal that the room for improvement lies elsewhere, and learning that can justify a round, particularly near the start of hill-climbing. The analyzer subagent is told that it may propose this kind of move, which is trying a different lever entirely.